One kind of reasoning block in a Claude API stream is already complete in its opening event, so code that assembles blocks by hand has to save what `content_block_start` delivers. The same code should tolerate an estimated token count arriving afterward for that block. Ordinary `thinking` blocks behave otherwise, starting empty and streaming their content in deltas. The block that comes in one piece is `redacted_thinking`, returned when part of the reasoning is redacted for safety.